The Anthropic Python SDK raises a typed exception for each common Claude API failure. `anthropic.BadRequestError` signals a bad request, with details in `e.message`. `anthropic.AuthenticationError` means an invalid API key, and `anthropic.PermissionDeniedError` means the key lacks required permissions. `anthropic.NotFoundError` points to an invalid model or endpoint. `anthropic.RateLimitError` reports rate limiting, and `anthropic.APIConnectionError` reports a network error.

```python
try:
    response = client.messages.create(...)
except anthropic.BadRequestError as e:
    print(f"Bad request: {e.message}")
except anthropic.AuthenticationError:
    print("Invalid API key")
```